A travel agency's operations manager learns that a booking assistant was tricked by a malicious message on Monday. The conversation was closed that day, so she wonders whether the problem ended with it.

It may not have. Anthropic's guide "Zero Trust for AI Agents" makes safeguarding agent memory Phase 7 of its agent implementation workflow because of this risk. Memory poisoning, in which an attacker corrupts an agent's stored context, differs from attacks that target a single session. It persists across interactions and influences the agent's behavior long after the initial compromise.

The guide says effective protection requires three things: isolation between users and sessions, integrity verification of stored content, and policies governing how long sensitive context persists. The manager can ask her technical team whether the assistant has each of the three.